**Design note: one async-tools pattern for Java, PHP and Ruby services**

Three of our services call the Claude Messages API and expose a tool that starts a job lasting several minutes. All three will use async tools, meaning that the service answers the tool call straight away with a running result and sends the job's outcome in a later `tool_result`. We fix two values across the services: 10 client retries, and a 600-second maximum on the wait tool, the tool Claude calls when it has nothing else to do or say until a result arrives.

The Java service relies on builders throughout. Its client is `AnthropicOkHttpClient.builder().fromEnv().maxRetries(10).build()`. Its wait tool is wrapped in the tool union, with the limit written as `600L`: `ToolUnion.ofWaitTool20261101(WaitTool20261101.builder().maxWaitSeconds(600L).build())`. A running result gets `.status(ToolResultBlockParam.Status.RUNNING)` on `ToolResultBlockParam.builder()`.

In the PHP service, retries travel in the request options: `new Client(requestOptions: ['maxRetries' => 10])`. Both other pieces use `with` and named arguments. `WaitTool20261101::with(maxWaitSeconds: 600)` declares the wait tool, and `ToolResultBlockParam::with(...)` receives `status: Status::RUNNING`. The classes to import are `Anthropic\Messages\WaitTool20261101` and `Anthropic\Messages\ToolResultBlockParam\Status`.

Ruby stays closest to the JSON of the request. `Anthropic::Client.new(max_retries: 10)` creates the client, the entry `{type: "wait_20261101", name: "wait", max_wait_seconds: 600}` goes in `tools`, and the first `tool_result` has `status: "running"`.

The spellings differ in a way that matters during review. Java and PHP use camelCase (`maxRetries`, `maxWaitSeconds`) and an uppercase `RUNNING`, whereas Ruby uses snake_case (`max_retries`, `max_wait_seconds`) and the lowercase string `"running"`.